A controller at a small firm exports a spreadsheet from her blockchain accounting system late in the month. She has a few minutes before a meeting and wants to know what the file says, without scrolling through a repeat of every row. The tres-report-analyzer skill, part of the TRES Finance plugin for Claude Code, is written for this case. It analyzes TRES Finance report exports in XLSX format. In its third step, "Present findings", the skill tells Claude: "Keep it concise -- the user wants insights, not a data dump." The step also fixes the opening. Claude is to start with a single line that identifies what the report is and which period it covers, and only then move on to the findings. For the controller, that first line confirms which export and which dates the rest of the summary describes.